Partway through cleaning up workspaces for an online bookstore's Claude Console organization, a developer finds that admin requests which worked earlier now return 401. Nothing in his script has changed.

He is using an access token with the `org:admin` scope, exported to `ANTHROPIC_AUTH_TOKEN`. That token is short-lived, and nothing refreshes the value held in the variable. His first step is to repeat the export with the `ant` CLI, which fetches a new token if the old one has expired:

```bash
export ANTHROPIC_AUTH_TOKEN=$(ant auth print-credentials \
  --profile admin --access-token)
```

Should the 401 responses continue, he signs in again with the same login command he used originally, then runs the export once more. In his case that command was:

```bash
ant auth login --profile admin --admin
```